# Design note: handling version refusals in an Agent SDK application

**Context.** An Agent SDK package bundles its own Claude Code binary. When the API enforces a minimum Claude Code version, it checks the version reported by the binary that made the request, which for this application is the bundled one. A version below the minimum gets a 400 with the error code `claude_code_version_too_old`.

**Permanent fix.** Upgrade the SDK package, restart the application, and start a new session. A build shipped as a compiled single-file executable has to be rebuilt. The `claude update` command that the error text suggests is the route for a Claude Code that someone installed directly. In the same way, the Claude desktop app is fixed by updating the app, and the binary inside the VS Code extension by updating the extension. These routes cover everything except a self-hosted environment.

**Interim behavior.** The response depends on which minimum the message names.

When a model sets the minimum, the text reads like this:

```text
Claude Code 2.1.219 does not support this model; version 2.1.255 or newer is required.
```

The running session can continue on another model. A TypeScript application calls `setModel()` on the SDK's `Query` object, in streaming input mode. A Python application calls `set_model()` on `ClaudeSDKClient`. The CLI equivalent is `/model`.

When the organization sets the minimum, the text reads like this:

```text
Claude Code 2.1.285 or later is required for your organization.
```

The update has to come before further work, so the application should report the error and wait for the upgraded build.

**Decision.** The application offers a model switch for the per-model wording only, and both wordings prompt an SDK package upgrade.